`strict_mcp_config=True` is a `ClaudeAgentOptions` setting in the Python Claude Agent SDK that limits a session to the MCP (Model Context Protocol) servers the options themselves declare. If it is omitted, MCP servers configured on the machine or account attach to the session, and their tool definitions enter every request. The Claude Cookbook scheduled repository reviewer declares no servers, so its sessions have none.

```python
from claude_agent_sdk import ClaudeAgentOptions

options = ClaudeAgentOptions(strict_mcp_config=True)
```